A desktop music-practice app shows a spinner while it waits for a login to finish. Its designer suggests a shortcut for students who are already signed in to Claude on their phones: display a scannable link, let them approve there, and have the laptop pick up the result.

Sign in with Claude, a beta feature of Claude Platform, warns against that design. When an app waits for the sign-in's result, the sign-in must be completed on the device that runs the app. Desktop, mobile, and CLI apps are all examples of apps that wait. If the sign-in finishes somewhere else, someone else can be signed in as your user.

The music app should drop the phone handoff. The student goes to `https://auth.claude.com/oauth/authorize`, signs in to Claude, and approves the app on the same laptop where the practice app is running and waiting.